**How to Launch a First TV Campaign with Vibe.co and Claude**

Vibe.co is a streaming TV advertising platform that connects to Claude. These steps lead from having no account to publishing a campaign.

1. **Create an account.** If you are new to Vibe, sign up for a free account at vibe.co.

2. **Connect it to Claude.** Do this from Vibe.co's listing on the Claude marketplace. According to that listing, Claude sees only the advertisers that your Vibe login can access.

3. **Decide whom to reach.** Campaigns can target your own CRM (customer relationship management) lists, website visitors, lookalikes, B2B company lists or Walmart Audiences.

4. **Describe the campaign in plain language.** The listing's sample request targets website visitors: "Create a retargeting campaign for my California site visitors at $200/day, optimized for purchases."

5. **Let Claude prepare it.** Claude drafts the budget, schedule, audiences and channels, and it attaches your creatives. The listing says that new campaigns are saved as drafts.

6. **Review the draft.** Check what Claude prepared before going further.

7. **Publish when you are ready.** Vibe.co's listing states that publishing always asks for your approval before anything goes live or spends money.

The same approval applies after launch. Resuming a campaign or changing its budget also always asks you to approve first, the listing says.